Token revocation on a Claude Enterprise MCP tunnel has a limit worth knowing: it leaves any certificate authority (CA) that the token added in place. That CA remains trusted until an Owner (Owner or Primary Owner) revokes the CA itself. Anthropic does not email anyone when a tunnel's CAs change, so the organization has to look out for CAs that it didn't add.